Tomás manages tooling for forty engineers who use Claude Code billed through their AWS account. He does not want the whole team to land on a different model on the same morning, because he prefers to try a new one first and switch people over on his own schedule.

The team runs Claude Code on Claude Platform on AWS, the Anthropic-operated Claude API with AWS authentication and AWS Marketplace billing. For a team deployment, the fix is to pin model IDs explicitly, so that a new release doesn't move everyone at once. Four environment variables do this, one per model family:

```bash
export ANTHROPIC_DEFAULT_FABLE_MODEL=claude-fable-5
export ANTHROPIC_DEFAULT_OPUS_MODEL=claude-opus-4-8
export ANTHROPIC_DEFAULT_SONNET_MODEL=claude-sonnet-5
export ANTHROPIC_DEFAULT_HAIKU_MODEL=claude-haiku-4-5
```

These IDs are the same ones the direct Claude API uses. Without pins, aliases such as `opus` follow Claude Code's built-in defaults for Claude Platform on AWS.